`setup-zoom-websockets`, a skill in the partner-built Zoom plugin for Claude, includes a Node.js keep-alive pattern for Zoom WebSocket connections. The pattern uses `setInterval` with a 30000 millisecond period, so it runs every 30 seconds. On each run it checks that the socket's `readyState` equals `WebSocket.OPEN` and calls `ws.ping()` only in that case. Here `ws` is the connection object created with the `ws` package.

```javascript
// Send ping every 30 seconds
setInterval(() => {
  if (ws.readyState === WebSocket.OPEN) {
    ws.ping();
  }
}, 30000);
```